# Troubleshooting: missing or refused tools in `claude plugin eval`

These entries apply to Claude Code's `claude plugin eval` command, which scores a plugin against test cases and takes tool grants through `--allow-tools`.

**A tool appears as `not granted` in the progress output.**
The case requested a tool that you did not grant. Eval runs show no permission prompts, so Claude Code drops a built-in tool that lacks its grant from the session. Add the tool to `--allow-tools`.

**A case shows a run error and scores 0 after you granted a shell.**
Granted shell commands must run in the OS-level sandbox. When Bash or PowerShell is granted and the machine has no sandbox backend, Claude Code refuses each run rather than executing it unconfined, and the score is usually 0. On Linux, install `bubblewrap` and `socat`. Native Windows has no backend at all, so move the suite to WSL2.

**The refusal happens on a machine your organization manages.**
A `sandbox` key in the organization's managed settings may be responsible. The error starts with:

```
A shell tool (Bash or PowerShell) was granted but this machine cannot confine it (no sandbox backend on this platform, or it is not installed)
```

If a managed key is at fault, the message finishes with `this machine's managed settings:` followed by the key. The per-run progress line truncates that ending, so look elsewhere. In a run without `--json`, the summary table's `NOTES` column shows it, for example `sandbox.enabled is false`. In a run with `--json`, it is in the run's `error` field of the JSON result. Either ask your administrator whether the setting can be changed for your machine, or remove the shell grant from that run.